`docker build . -t computer-use-demo:local` manually builds the Docker image for the Anthropic Computer Use Demo, a project in the anthropics/claude-quickstarts repository, and tags it `computer-use-demo:local`. The build is an optional part of the development workflow. A developer who skips it can give the development `docker run` command the image `ghcr.io/anthropics/anthropic-quickstarts:computer-use-demo-latest` in place of the local tag.

```bash
docker build . -t computer-use-demo:local  # manually build the docker image (optional)
```